**Worked example: counting the hidden charges of shrinking a Claude API conversation**

A team runs a long tool-using agent on the Claude API and wants to reduce its history. Each method has a charge that a simple count of removed tokens misses.

**Context editing.** The first plan has the server clear old tool uses on every turn. Every clear rewrites the cached conversation, so the plan pays a cache write each time. The team raises the trigger so that only a few large clears occur, and sets `clear_at_least` so that any clear removing too little to justify the write is skipped. They record the feature as a way to gain window space and expect no saving from it.

**Compaction.** Next they try the server-side summarize-and-continue edit. The extra charge here is the summarization call, which bills as an ordinary request; they read it from `usage.iterations`. They also supply custom `instructions`, and since that string replaces the default summarization prompt entirely, they write into it the task-critical state the default would have retained.

**Client-side pruning.** Last, they consider collapsing large tool results to one-line extracts when each work phase finishes. They check Anthropic's Preserved thinking page first. On a model that runs the preserved-thinking check, the rewrite would invalidate all later thinking blocks. Their model does not run it, so pruning is available. The charge is a cold cache miss. With three prunes and a message array that stays byte-identical between them, they pay three such misses. If the client kept adjusting earlier messages on each turn, a new miss would arrive with every turn.